Storage locations in Zoom Video SDK BYOS (Bring Your Own Storage) can be several in number, though only one of them is the default at any time. The Zoom plugin for Claude notes that the default is switched through the ellipsis menu. It also notes a limit on deletion: a storage location that is the only one cannot be removed, and another has to be added first.